# Questions and answers: hidden causes in CI runner failures

These answers follow the runner-infra triage reference in Anthropic's anthropics/oncall-kit repository, a fictional worked example about the machines (runners) that execute CI jobs.

**A job's summary says a test failed. Why look further?**
Out-of-memory (OOM) and disk-full conditions disguise themselves as test failures, and they pass as "runner flakiness" just as easily. The reference therefore says to take one dead job and read its full log, not the summary.

**The capacity chart goes flat after each deploy. What is happening?**
Check how the metric is emitted and consumed. When it produces one series per pod and a consumer reads the first series in the list, that consumer is usually showing the last minutes of a dead pod instead of the live fleet.

**How is the chart fixed?**
Aggregate across the series in the query itself, with max or sum. The reference says never to index into the series list. It records this pattern as seen once, in the invented incident INC-149.

**Jobs keep dying at the same time on the clock. What is the suspect?**
A cron job, meaning a scheduled task, such as cleanup or image garbage collection (image GC). If one fires at that wall-clock time, the usual explanation is that it is killing or starving live jobs. The step is to correlate the cron schedule with the failures and propose rescheduling it.

**How firm is the cron explanation?**
The example marks it as unverified. Its provenance reads *(seen 1×, unverified: INC-125)*.